**Exactly which failures does `client.Beta.Agents.New()` retry?**

*I'm documenting failure modes for my team and want the precise list for the Anthropic Go SDK.*

Two failures only. The SDK tries again after a 429 Too Many Requests response, and after failing to connect to the API, in which case the request was never sent. What these cases share is that the API hasn't processed the request, so repeating it can't produce a second resource.

Anything else is returned to your code on the first occurrence. That holds even if the response includes `x-should-retry: true`, a header that the SDK does obey for most methods, such as `client.Messages.New()`. The narrower rule covers some create methods, with `client.Beta.Agents.New()` as one example, and exists to avoid duplicates.